**Server declared, vault attached, calls still unauthenticated**

A developer using the Claude Managed Agents beta adds an MCP server to an agent, passes a vault when creating the session, and sees the agent's MCP calls fail authentication. The thing to verify is whether the credential and the agent point at one server. Placing the two addresses side by side, the developer can ignore upper versus lower case in the host, a default port, or a final slash. A changed subdomain, path or non-default port explains the failure. The addresses to compare are the vault credential's `mcp_server_url` and the agent's `mcp_servers[].url`.